Premium, delta, gamma, vega, theta and implied vol are the six figures taken when the LSEG Financial Analytics Plugin's volatility workflow prices an option. The instruction that produces them reads:

```
Call `option_value` with the underlying, strike, and expiry.
```

Pricing with this tool is the fourth step of the `/analyze-option-vol` command, and it follows the discovery of available option templates.